**Reading a Claude Tag Bundle's credentials without their secrets**

No secret comes back when a Claude Tag Bundle's credentials are read through Anthropic's beta Organization API, whether the caller asks for all of them or only one. To see every credential, sorted newest first by `created_at`, the caller uses List Bundle Credentials at `GET /v1/organizations/claude_tag/bundles/{bundle_id}/credentials`. To fetch a single credential, the caller appends its identifier and uses Get Bundle Credential at `GET /v1/organizations/claude_tag/bundles/{bundle_id}/credentials/{credential_id}`.